**Skills in a Claude Code plugin**

A skill is a `SKILL.md` file that Claude can load when its description matches the task at hand. In a Claude Code plugin, every skill gets its own directory under `skills/`, as in `skills/review/SKILL.md`. Its frontmatter should carry a `description`, which tells Claude when to use it:

```markdown
---
description: Reviews a pull request for style and test coverage. Use when asked to review code.
---

Review the changed files. Report style problems first, then missing tests.
```

The user can also run the skill as a command, here `/my-plugin:review` in a plugin named `my-plugin`.